**Quickest way to confirm my MCP tool is linked to its MCP App UI?**

List the tools on the running server and inspect the tool's entry. For a server listening on `http://localhost:3000/mcp`, such as the `roll_dice` quickstart server, send `tools/list` from a second terminal:

```bash
curl -sS -X POST http://localhost:3000/mcp \
  -H 'Content-Type: application/json' \
  -H 'Accept: application/json, text/event-stream' \
  -d '{"jsonrpc":"2.0","id":2,"method":"tools/list","params":{}}'
```

A linked tool's entry ends with a `_meta` object that names the `ui://` resource holding the UI's HTML. For `roll_dice`, that resource is `ui://quickstart/dice`. An MCP Apps host reads this same field to discover the UI, so seeing it here tells you the tool points where it should. Restart the server after editing it so the response reflects your changes.